**Q: A coworker says "the Anthropic SDK" is the only supported way to work with the Claude API. Is everything else community-made?**

No, the SDKs are one of four official categories of tooling that Anthropic provides for the Claude API. The client SDKs are general-purpose clients for the Messages API. The `ant` CLI is a command-line tool for shell scripts and interactive sessions. The `anthropics/anthropic` Terraform provider manages Claude Platform resources, such as workspaces and agents, as code. The fourth category is libraries and integrations: packages and compatibility layers that make Claude available inside another framework's API surface instead of through the Messages API directly. A script, an application, an infrastructure config, and code built on another framework each have an official option.